A language tutoring site keeps each lesson's back-and-forth in the PHP session. Before storing anything, a helper trims and tidies every string, and it discards fields that look like noise. One such field on Claude's reply is a run of unreadable characters next to the reasoning.

That field is the `signature` of a `ThinkingBlock`, the block in which the Anthropic PHP SDK delivers Claude's extended thinking. It is an opaque string, so the application does not interpret it. If thinking blocks are passed back in a multi-turn conversation, the signature has to be preserved verbatim.

```php
use Anthropic\Messages\ThinkingBlock;

foreach ($message->content as $block) {
    if ($block instanceof ThinkingBlock) {
        $signature = $block->signature; // store exactly as received
    }
}
```

The tidying helper must skip this value: no trimming, shortening or dropping when the block will be sent again on the student's next turn.